**Q: Most of my Claude scheduled tasks moved to the cloud, but my every-15-minutes one is still local. Bug?**

That's expected. Claude Desktop can move scheduled tasks saved on your computer to the cloud, but some tasks stay where they are. A task that runs more than once an hour is one such case, and a 15-minute cadence falls into it. Another case is a task that uses a project saved on your computer. Those two are examples rather than a complete list, so a task could remain on the computer for a different reason.